**The `stop` and `terms` arguments**

`stop` and `terms` are arguments that Claude Code's `/ship` and `/steward` both accept. They concern the watch, in which Claude keeps checking a pull request and pushes fixes. `/ship stop` or `/steward stop` ends the watch; if Claude is working at that moment, it ends when the current turn does. `/ship terms` or `/steward terms` shows what Claude may do during a watch and what limits it. To see your host's terms, type `terms` while the watch runs.